**How to audit a codebase before enabling client-side fallback**

One middleware setting on a Claude SDK client affects every beta Messages call that the client sends. For client-side fallback (beta), which retries refused requests on your listed fallback models, four existing features can clash with it. Search for each one first.

1. **Search for `fallbacks`.** Any request that sets this parameter raises an error when it passes through a client that has the middleware. Route those calls through a second client built without middleware. In Python:

```python
from anthropic import Anthropic, BetaRefusalFallbackMiddleware

fallback_client = Anthropic(
    middleware=[BetaRefusalFallbackMiddleware([{"model": "claude-opus-4-8"}])],
)
plain_client = Anthropic()  # for requests that set fallbacks
```

2. **Search for `speed`.** Fast mode is requested with `speed: "fast"`, and the retry carries that value over unchanged. If the fallback model has no fast mode, the retry can fail. Confirm that each model on your list supports fast mode, or remove the setting.

3. **Search for message threads and the tool runner.** A retry fails when the refused request continues a thread. You may be using threads without having chosen them, because they're the default in the SDK's tool runner.

4. **Search for `resumption` and automatic resume.** Resumable Messages can't be combined with the middleware. That holds both when `resumption` is turned on and when you use the automatic resume in the SDK helpers.

These clashes differ in kind. The `fallbacks` conflict is an error on the request that sets the parameter. The fast mode and thread problems affect the retry, so a test run in which nothing is refused doesn't exercise them. Don't treat a clean run of ordinary prompts as evidence that items 2 and 3 are safe.